An operations developer at a property company wants an agent to attach floor plans to a listings form. Every attempt to attach a file is refused, and the agent cannot tell where downloaded files were saved.

That is the default behavior of the browser toolset (`browser_toolset_20260801`, beta, Anthropic TypeScript SDK) when the `filePolicy` option is unset: uploads are refused and download paths stay hidden. The option takes a `BetaFilePolicy`, such as `BetaNodeFilePolicy`. The SDK runs it on `file_upload` before the call reaches the driver, and an exception from the policy refuses the call.

```ts
const browser = new MyBrowser(backend, {
  filePolicy, // a BetaFilePolicy
  confirm,    // her approval callback
  configs: { file_upload: { enabled: true } },
});
```

`file_upload` is off by default and cannot be enabled without `confirm`. It lets the page being browsed read files from the browser host.